A need for the lowest-latency events points a Zoom integration toward websockets, and without that need webhooks are an acceptable event model. This rule is one branch of the "Fast Decision Tree" in the General Skill 5-Minute Preflight Runbook, the checklist for the `general` skill of the partner-built Zoom plugin for Claude, kept in the anthropics/knowledge-work-plugins GitHub repository.